**How sign-in works with multiple identity providers in Claude**

Multiple identity providers, a beta feature for Claude parent organizations enrolled in centralized management on Enterprise plans and Claude Platform, decides sign-in by email domain. Each user signs in through the identity provider (the single sign-on application, such as an Okta app integration) that serves their email domain. A user who is able to use more than one identity provider picks among them at sign-in.